**Aren't Claude Tag API workspace and channel IDs permanent? I used them as primary keys.**

They aren't guaranteed to last. In the beta Claude Tag API, a channel or workspace can be removed or can receive another ID, and the stored value then returns `404`. To recover, look the workspace up in your list of workspaces, or find the channel using Slack's own IDs, and save the ID that comes back.

One caution applies before you overwrite or delete a row. If the request to list your workspaces fails too, the `404` doesn't show that the stored ID is stale, and it might still be valid. Hold on to it, fix the listing error, and only then decide whether the ID changed.